# Design note: an inventory of Claude Code Review repositories and runner pools

**Goal.** Maintain two tables, one of repositories in org-level Claude Code Review configuration and one of self-hosted Claude Code runner pools, by replaying activities from the Compliance API feed, `GET /v1/compliance/activities`.

**Keys.** Repository rows are keyed on `config_id`, the ID of the repository configuration. Pool rows are keyed on `runner_pool_id`, such as "ccpool_01HX...". Names are stored as attributes.

**Repository rows.** Insert a row on `claude_code_review_repository_added`, storing `repo_name`, `repo_owner` (a GitHub org or user) and `trigger_mode`, which says when code review is triggered. Close the row on `claude_code_review_repository_removed`. That activity's `config_id` refers to the deleted configuration, and its name and owner are the values at deletion time, so they go in separate columns from the values at addition.

**Spend limit column.** Fill it from `claude_code_review_repository_updated`. The field `monthly_limit_usd_cents` is the repository's monthly Code Review spend limit after the change, and `previous_monthly_limit_usd_cents` is the limit before it, absent when none was set. Both are in US cents, so 5000 means $50. The column is nullable: when `monthly_limit_usd_cents` is absent, the repository has no limit of its own, and the organization default applies if one is set. That default arrives on a different activity, as `repo_monthly_limit_usd_cents` on `claude_code_review_config_updated`.

**Pool rows.** Insert a row on `claude_code_runner_pool_created`, which always includes the `display_name` given at creation. Close it on `claude_code_runner_pool_deleted`. There, `display_name` is optional and reflects the name at deletion time, so the handler keeps the stored name when the field is missing.